A `usage.output_tokens` figure larger than the token cap set for a request is possible in the Message Batches API when that request uses server tools. Such a request can call the model several times, and the cap is applied per call to the requested model rather than to the request's total output. The per-call cap is `max_tokens`, found in each request's `params` in the beta `POST /v1/messages/batches` body.